A contractor building a Windows desktop app for a tutoring company adds Zoom meetings to his C++ project, and the build stops with errors in files he never wrote. He wonders whether his project is set up wrong or whether the Zoom library itself is at fault.

A guide in the Zoom plugin for Claude addresses this. The plugin is partner-built and lives in the GitHub repository anthropics/knowledge-work-plugins. Among its Windows Meeting SDK troubleshooting files is "Common Build Errors and Solutions", which states that the Zoom Windows SDK has several header dependency bugs that cause compilation errors. The guide covers the most common issues, giving symptoms, a root cause and a solution for each. They include an undefined `uint32_t`, an undefined `AudioType` and an incomplete `YUVRawDataI420` type. The file is at `partner-built/zoom-plugin/skills/meeting-sdk/windows/troubleshooting/build-errors.md`, and he can compare his compiler messages against its symptom lists.